**Q: We're on the Claude Team plan for scientists and one project keeps eating more capacity than our seats provide. What can we do?**

You can apply for extra usage credits. When a project on the Claude Team plan for scientists outgrows its existing capacity, Anthropic directs the group to the AI for Science program, its grant program for ambitious research, which provides funding in the form of those credits. Extra usage is listed alongside the plan's two seat types as something you apply for, with no monthly price attached. Within the plan itself, a Premium seat offers 5x more usage than a Standard seat, subject to extra usage limits, along with higher limits for long-running analyses.